**Can I see which settings actually apply to each org, and open the real chats and files, through the API?** *We're on Claude Enterprise. An event telling me a chat was created isn't the chat itself.*

Yes to both. For Claude Enterprise organizations, the Compliance API covers the effective settings in force for each organization. Its chat, file, and project endpoints return the underlying chats, files, and projects from claude.ai organizations, the linked organizations where users chat and store content.

These calls need a Compliance Access Key carrying the relevant scope. The `read:compliance_activities` scope is the one for the Activity Feed, which reports events such as `claude_chat_created`. Content endpoints serve Claude Enterprise data only.